**Q: I'm new to Claude for Financial Advisors and never remember commands. What do I type to get a portfolio review going?**

The slash command is one option among several. The portfolio-rebalance-review skill in Anthropic's Claude for Financial Advisors plugin lists these triggers:

- "portfolio review"
- "/portfolio-rebalance-review"
- "drift analysis"
- "rebalance [client]"
- "how is [client]'s portfolio positioned"
- "rebalance rationale"
- "map [client] to a model"

In the bracketed phrases, [client] stands for the client's name. Only one of the seven triggers is a slash command. The other six are ordinary phrases that cover a general review, a drift check, a rebalance, a rationale and a model mapping.